Only the workspace level of membership has an `add` operation in the Claude Admin API. The people in a workspace can be added, listed, updated and removed through `client.beta.organization.workspaces.members` in the Python SDK, which maps to `/v1/organizations/workspaces/{id}/members`. The people in the organization as a whole can be listed, updated and removed, and the resource for them goes by another name: `users`, at `/v1/organizations/users` and `client.beta.organization.users`.

```python
client.beta.organization.users.list(limit=10)
```